To learn what went wrong in a failed Claude API call, read the nested object in the JSON body. The outer `type` only says `"error"`. The specific category, such as `invalid_request_error`, sits in the `type` field of the `error` object, and the explanation sits in its `message` field. The request's ID appears at the top level as `request_id`.

```json
{"type": "error", "error": {"type": "invalid_request_error", "message": "max_tokens: Field required"}, "request_id": "req_011CSHoEeqs5C35K2UUqR7Fy"}
```